`outcome_evaluations[].result`, read from the response to `GET /v1/sessions/{session_id}`, gives the status of an outcome in Claude Managed Agents (beta). An outcome is the end result that a grader evaluates against a rubric. The field reports `pending`, `running` or `evaluating` until an evaluation completes, and afterward holds a value such as `satisfied`. Polling this field is one of two options. The other is to listen for the `span.outcome_evaluation_end` event on the session's event stream.